`verifyWebhook(req)` is the signature check shown in the Team Chat samples reference of the Zoom plugin for Claude. It assembles a message from the prefix `v0`, the request timestamp and the JSON-stringified body, computes an HMAC-SHA256 hex digest of that message with `SECRET_TOKEN`, and returns true only when the `x-zm-signature` header equals `v0=` followed by the digest.

```javascript
function verifyWebhook(req) {
  const signature = req.headers['x-zm-signature'];
  const timestamp = req.headers['x-zm-request-timestamp'];
  const message = `v0:${timestamp}:${JSON.stringify(req.body)}`;
  
  const hash = crypto.createHmac('sha256', SECRET_TOKEN)
    .update(message)
    .digest('hex');
  
  return signature === `v0=${hash}`;
}
```